Two Claude offerings on the same cloud can be billed in different ways. On AWS, Amazon Bedrock is operated by the partner, and the cloud provider invoices you for it. The other AWS route is operated by Anthropic and billed through a marketplace, and it is called Claude Platform on AWS. Its Anthropic-operated, marketplace-billed counterparts are Claude in Microsoft Foundry and Claude Models on Google Cloud (Anthropic managed).